`unset ANTHROPIC_API_KEY` and `export ANTHROPIC_AUTH_TOKEN=...`, the environment commands in an admin sign-in with Claude's `ant` CLI, change variables only in the shell where they ran. Closing that shell undoes both. To go on using the shell, remove the token variable, and restore your API key if you use one:

```bash
unset ANTHROPIC_AUTH_TOKEN
export ANTHROPIC_API_KEY=sk-ant-api03-...
```